**Q: First week with Claude Managed Agents here. I made a vault in Java and it's empty. How do I actually put someone's Slack login into it?**

A vault is only the container for MCP server credentials, so the next step is a separate call that creates a credential inside it. In the Anthropic Java SDK that call is `client.beta().vaults().credentials().create(...)`, part of the beta API. Pass the vault ID first, as a positional argument, followed by a `CredentialCreateParams` with a display name and an `auth` value.

```java
var credential = client.beta().vaults().credentials().create(vault.id(),
    CredentialCreateParams.builder()
        .displayName("Alice's Slack")
        .auth(slackAuth)
        .build());
```

In this snippet, `slackAuth` stands for the object describing the login. For an OAuth-protected MCP server such as Slack's, build it as a `BetaManagedAgentsMcpOAuthCreateParams`.